**Our spec goes stale the second someone replies in the channel. How do I give the whole squad one place to look?**

Ask Claude Cowork to publish the design spec as an artifact. Your cross-functional team then has one link to it. To refresh the content, re-run the skill that produced the spec, such as /design-handoff from the Design plugin, or schedule it to run. An example prompt:

```
Publish that spec as an artifact for the squad. Keep a "decisions changed since last version" section at the top.
```

The second sentence of that prompt asks Claude to keep the changed decisions at the top of the spec, ahead of the other sections.